**If srt blocks Unix socket creation on Linux, how do its own network bridges get started when they need those sockets?**

They start before the filter is applied. Anthropic Sandbox Runtime (srt) sets up its seccomp syscall filter in two stages. In the first, the outer bwrap (bubblewrap, the Linux sandboxing primitive that srt uses) creates the sandbox with filesystem, network and PID namespace restrictions. The socat processes that do the network bridging, and that need Unix sockets, then start inside that sandbox, and the wrapper waits until both of them listen. The filter that blocks Unix socket creation comes afterwards, in the second stage, when the `apply-seccomp` binary applies it and execs the user command.